`Output preference` is a line in the `## Business context` block, the stored business profile of Anthropic's small-business plugin. The onboarding skill `smb-onboard` captures it, and it overrides the default output format. It takes six values: `visual artifacts`, `docx`, `md`, `notion`, `canva` and `best for skill`. The default is `visual artifacts`, which also applies when the line is absent. A one-off request such as "give me this as a Word doc" beats the stored value, for that run only.